# Handling a failed Claude Tag Bundle detach

Error handling for a Claude Tag Bundle detach has to cover two groups of failures. One group is the general HTTP errors that any Claude API method can return. The other is the set of codes specific to the beta Detach Bundle endpoint, for example `api_key_scope_missing` with HTTP status 403. To tell those specific codes apart, a client reads the response body at `error.details.error_code`.